A clinical professor who already supervises students through case rounds and one-on-ones may prefer to keep oversight there rather than inside software. Anthropic's legal-clinic plugin allows for that with a setting that suppresses the review queue and adds no additional gates. The standard AI-assisted label and the verification prompts remain on outputs all the same. `/legal-clinic:cold-start-interview`, the plugin's setup skill, presents this option as the lighter-touch supervision style.